**My teammate says the plugin shares call fails unless you send the `ce-plugins` beta header. Is that true?**

It isn't required. List Plugin Shares in the Claude Plugins API (Claude Enterprise organizations only) accepts the header `anthropic-beta: ce-plugins-2026-09-01`, but a request works without it. The rule to remember is that a request which leaves out the beta header must send `anthropic-version`. If your teammate's call omitted both headers, it broke that rule.

This request has no beta header and sends the version header:

```bash
curl https://api.anthropic.com/v1/organizations/plugins/$PLUGIN_ID/shares \
    -H 'anthropic-version: 2026-10-21' \
    -H "Authorization: Bearer $ANTHROPIC_API_KEY"
```